Client-side fallback works through its model list in order. When a Claude request is refused, this beta SDK middleware sends the original request to the next listed model, and it keeps going until a model answers or no models remain. If every model declines, no error is raised for that outcome. The caller receives the last refusal as the response.